A stargazing planner wants to send each prompt-cache miss to a matching log category, and its developer needs to know what the Claude API's explanation can say.

Cache diagnostics, offered on some platforms, compares consecutive requests server-side when each includes a `diagnostics` object linked by `previous_message_id`. On later turns, `diagnostics.cache_miss_reason.type` names where the two requests diverged: the model, the system prompt, the tools or the message history. Those results point to the part of the prompt-building code worth inspecting.

Other results name no cause and belong in a separate category. `unavailable` means that no comparison was made, as does `previous_message_not_found`. The following value means the comparison wasn't ready yet:

```json
{"cache_miss_reason": null}
```

In that case the planner should draw no conclusion and check the next turn.